At a solar panel installer, field crews pull site surveys from an in-house server by asking Claude. The developer already forwards organization activity into a paging system and wants the pager to ring whenever the set of trusted certificate issuers for that link changes.

The link is a Claude Enterprise MCP tunnel, and the Compliance API, when turned on, reports these changes. A certificate authority (CA) is what Anthropic checks your proxy's server certificate against. Two activities track it:

| Activity | Meaning |
| --- | --- |
| `tunnel_certificate_added` | A CA was added |
| `tunnel_certificate_revoked` | A CA was revoked |

Create an alert for each. The addition matters because Anthropic sends no email about a CA change, and an attacker who holds a connect token and a setup token can add their own CA. Pair the alerts with scheduled checks of the tunnel's CAs, since alerts alone aren't enough.